A business owner's advisor has two questions before Thursday's meeting. How large are the household's private fund holdings compared with everything else? And do the names on the accounts match what the will and trust intend?

Anthropic's Claude for Financial Advisors plugin has one skill for each. `/alts-brief` gives a meeting-ready read on a household's alternative investments, sized against the liquid book, so the advisor sees the alternatives in proportion to the liquid holdings.

`/estate-and-tax-brief` answers the second question by cross-checking the estate plan against actual account titling and beneficiaries. It also performs a prior-year tax look-back. Follow-up tasks in the CRM, the firm's client record system, are optional, and creating them is a write to a client system that pauses for the advisor's approval.